A data engineering lead at a logistics firm wants to write one instruction file for an AI analyst that queries the company warehouse, and she would like to see how a real team laid one out. Anthropic published such a model in the appendix of its June 3, 2026 article "How Anthropic enables self-service data analytics with Claude." The appendix gives the skeleton of Anthropic's main warehouse skill: the real file's structure, with internal specifics replaced by bracketed placeholders such as `[owning team]`.

The skeleton describes the skill as "The single source of truth for safe and effective [warehouse] querying," and says other skills reference it for query execution guidance. Anthropic says the skeleton isn't meant to be copied verbatim. It shows the kinds of sections the team found worth writing down, so the lead can take its outline and write her own contents.